An IT admin preparing the Claude Microsoft 365 add-in has to generate a customized manifest, grant Azure admin consent and write per-user routing config through Microsoft Graph. A guided path through those steps begins in Claude Code, since the tool is not available as a Cowork plugin. The admin installs with `claude plugin install claude-for-msft-365-install@claude-for-financial-services` and then runs `/claude-for-msft-365-install:setup`. The plugin behind these commands is claude-for-msft-365-install, part of Anthropic's anthropics/financial-services repository.